**Getting an answer you can check against the contract**

A café owner named Tomás has a supplier agreement open in Word and wants to know how much either side could owe if things go wrong. He has been pasting pages into a chat window, then scrolling back through the agreement to confirm each answer.

Claude for Word, an add-in generally available on Pro, Max, Team, and Enterprise plans, removes the copying and the hunting. It answers questions about specific sections, clauses, or defined terms in the open document. Tomás can type "What's the liability cap and is it mutual?" and the reply arrives with clickable citations. Clicking one navigates directly to the referenced section, so he can read the actual clause himself. A broader request works the same way, such as "Summarize the key commercial terms in this agreement."